`tool_choice` values of type `any` or `tool` force the model to use a tool, and Claude Sonnet 5.6 doesn't support them. Either type gets a 400 error from the Claude API, and the token counting endpoint rejects them too:

```text
tool_choice: type "tool" and "any" are not supported for this model.
```

Check for these settings when you migrate from Claude Sonnet 5, Claude Sonnet 4.6, Claude Sonnet 4.5, Claude Sonnet 4, Claude Haiku 5.5 or Claude Haiku 4.5.